**An A/B test that moves one conversation between Mythos versions**

Suppose an experiment sends the first turns of a chat to `claude-mythos-5`, the next few to `claude-mythos-5-2`, and the last ones back to `claude-mythos-5`. The first switch loses nothing, since the newer model reads its predecessor's reasoning. At the second switch no call fails, yet the reasoning from the middle turns is gone: the Claude API drops it because Claude Mythos 5 can't read thinking blocks produced by Claude Mythos 5.2.